Suppose Claude streams a call to a weather tool and the parsed input has no `location`, or holds a number there. The tolerant streaming parser in the Claude TypeScript SDK may accept that object, so a second check has to stand between the parser and the tool's code. In the beta tool runner, the second check is Zod validation performed ahead of `run`, and a tool gets it by being defined with `betaZodTool`.

```typescript
import { betaZodTool } from "@anthropic-ai/sdk/helpers/beta/zod";
import { z } from "zod";

const getWeather = betaZodTool({
  name: "get_weather",
  description: "Get current weather for a location",
  inputSchema: z.object({ location: z.string() }),
  run: async ({ location }) => `72°F and sunny in ${location}`,
});
```